**Glossary of terms for the Claude advisor tool**

These entries cover the advisor tool of the Messages API, a beta feature enabled with the header `advisor-tool-2026-03-01`.

**Executor model.** The faster, lower-cost model named in the request's top-level `model` field. It performs the task, produces the majority of the tokens, and chooses the moment to seek advice, just as it chooses when to call any other tool.

**Advisor model.** The higher-intelligence model that the executor consults in the middle of generation. Its product is strategic guidance: a plan, or a correction to the course the executor is on.

**`server_tool_use` block.** The block that marks an advisor call. It carries `name: "advisor"`, and its `input` is empty. The executor only signals that now is the time. Assembling the context for the advisor is the server's job.

**Transcript.** The material handed to the advisor as quoted context. It contains your system prompt, the tool definitions, earlier turns and tool results, and whatever text the executor has already written in the current turn. The executor's thinking blocks are not a dependable part of it, so a plan worked out only in thinking might not be seen by the advisor.

**`advisor_tool_result` block.** The block that brings the guidance back. It is returned to the executor and shows up in the response's `content`, a field that the C# and Go SDKs spell `Content`. Only the text of the advice reaches the executor. The advisor's own thinking does not. After receiving the block, the executor resumes generating, informed by the advice.